Granting `read:compliance_user_data` to a Compliance Access Key lets it read chats, messages, files, projects, session metadata and transcripts, and user preferences through Claude's Compliance API. The reach is wide. Such a key can read every chat, file, project, and session transcript in every organization that it covers, including content that the primary owner has not seen. Store it in a secrets manager, as you would a production database credential.